**Am I stuck with how /recruiting-pipeline behaves out of the box? I figured plugin skills were fixed.**

They aren't fixed. A plugin skill in Claude Cowork, such as `/recruiting-pipeline` from the Human Resources plugin, is a starting point. You can customize it with your own practices and expertise through conversation, or save the work you've just done as a skill of your own. After working through an interview debrief with Cowork, try:

```
Make what we've done in this task so far into a skill, or edit the /recruiting-pipeline skill with my feedback.
```

It takes a few minutes of conversation, and from then on the skill runs with your standards.